Before any PowerPoint is generated for a digest of recent funding rounds, two files are to be read: the pptx skill at `/mnt/skills/public/pptx/SKILL.md`, and its sub-reference `pptxgenjs.md`, which is for creating from scratch. This instruction to Claude appears under the heading "Nested Skills" in funding-digest, the skill in the partner-built S&P Global plugin (anthropics/financial-services) that produces a one-slide PPTX briefing.